**Subagent security review in Claude Code**

A subagent in Claude Code is an agent that Claude Code delegates a piece of work to, and a security review is one such piece of work. You ask for it in plain language, naming the code to examine:

```text
use a subagent to review src/api/ for security issues and report what it finds
```

The prompt has the subagent look through `src/api/` and has Claude Code report the findings. Replace the directory with a path from your own project before sending it.